The social-content-engine workflow in Anthropic's small-business plugin separates social posts from emails at four steps. At Step 2 the calendar gets a Path column that tags each row as Canva (social) or Text-only (no Canva). Step 6 generates Canva designs for social rows alone, and email rows are not passed to any Canva endpoint. Step 8 drafts the social captions and full plain-text emails with subject, preheader and body. Step 9 stages the social posts and surfaces the emails inline for the owner to copy into their email tool.